A hotel group's booking system is reachable through an internal MCP (Model Context Protocol) server, which reports a failure when a reservation number is unknown. The developer building a front-desk agent is sketching a layer to catch those failures and pass them to the model.

With Claude Managed Agents (beta), the self-hosted sandbox worker already relays them. The worker is the process in the developer's sandbox that serves the server's tools as custom tools. In a normal call, the agent emits an `agent.custom_tool_use` event, the worker forwards an allowed call over its open MCP session, and it posts the response as a `user.custom_tool_result`.

If the MCP server reports a tool error, the worker posts an error tool result, which the model can react to. The prebuilt `EnvironmentWorker` that serves these tools is available in the Python, TypeScript, and Go SDKs only.